A biotech scientist opens a protocol-drafting session by pasting several pages of preclinical findings and Phase 1 results. She hopes that the material will still be available when the later parts of the protocol are written.

The clinical-trial-protocol skill in Anthropic's anthropics/healthcare GitHub repository has a place for it. During initialization, the skill tells Claude to write `waypoints/intervention_metadata.json`, and that file's `initial_context` field preserves substantial documentation or detailed information from the user's initial prompt for later phases. The kinds of material the skill lists include an investigator's brochure, preliminary data, competitive analysis, chemistry data and engineering design documents, so her pages qualify.

The field is conditional. It is included only when the user supplied more than basic answers. Had she given only brief replies to the core questions about name, description, indication, population and special considerations, Claude's instruction would be to omit `initial_context` or set it to an empty string.